Every Monday, Keisha in people operations wants to chase colleagues who haven't joined the company's Anthropic organization. She cares about invitations still waiting for a reply and those that ran out, and she currently deletes the accepted rows from an export by hand.

The Claude API can do the sorting. Its List Invites endpoint, `GET /v1/organizations/invites`, has a `statuses[]` query parameter that filters by invite status. It accepts three values: `"accepted"`, `"expired"` and `"pending"`. The parameter is repeatable, and multiple values are OR'ed together, so an invite is returned if its status matches any of them. The developer who maintains Keisha's report changes the request to:

```
/v1/organizations/invites?statuses[]=pending&statuses[]=expired
```

Accepted invites are then left out of the response, and the manual cleanup step disappears.